`deny_reason` is the text an Inference hooks AI security server returns to explain a denial. The end user sees it when their request is blocked, and it is truncated at 500 characters. The AI security server is the HTTPS service Anthropic calls for allow or deny verdicts, in a feature available only to Claude Enterprise organizations. Anything written beyond the 500-character limit doesn't reach the user.